Find-and-replace looks like the fastest way to turn every `cma-onprem` into `cma-server`, and a developer at a greenhouse-monitoring company is about to run it over her Compose files. She is upgrading self-hosted Claude Managed Agents from 0.15.0 on Docker Compose, and one of her own mounts carries the old name on both sides.

Upgrades from 0.15.0 or earlier change paths inside containers: `/etc/cma-onprem/` becomes `/etc/cma-server/`, and `/run/cma-onprem/` becomes `/run/cma-server/`. A `volumes:` line lists the host path first and the container path after the first colon. Only the container path should be renamed, because renaming the host path makes Docker mount an empty directory.

```yaml
# Before
volumes:
  - /srv/cma-onprem/extra:/etc/cma-onprem/extra

# After, in the new release's file
volumes:
  - /srv/cma-onprem/extra:/etc/cma-server/extra
```

The host directory `/srv/cma-onprem/extra` keeps its name.